Before tightening outbound rules on Friday, security engineer Rashid wants to know whether cutting access to a plugin marketplace's host will leave developers unable to work on Monday. They use local Code sessions in Claude Desktop on third-party (3P), with automatic plugin updates on.

Blocking a host that plugin updates need doesn't prevent work from starting. Code sessions still start, and a plugin that Claude Code can't fetch stays at its installed version. The effect is that the plugin isn't updated.

If Rashid later wants updates to work again, he allows the host of each marketplace that has auto-update on and the hosts that its plugins come from, such as `github.com`. The port follows the address: HTTPS for `https://` addresses, and SSH on port 22 for `git@` addresses and for plugins listed only by a GitHub `owner/repo` name.